**Claude Code auto mode: `a hook changed this call's input after the model wrote it`**

This is a reason that Claude Code gives when it denies a tool call in auto mode. It means that a hook altered the call's input after the server-side classifier had reviewed it, so the review no longer covers what would actually run. Three kinds of hook can cause it: a mod's `tool.call` hook, a mod's `turn.step` hook, or a `PreToolUse` hook defined in settings. The message does not tell you which of them made the change.